Seventy thousand labor hours a year is the amount that Advantage Solutions, a retail solutions provider, is on track to redirect with a compliance tool for its event managers, built partly using Claude Code. One executive described those hours as "real people, real shifts, and real time that was going to paperwork and is now going back to our teammates," and he preferred to call it "a people story" over "an efficiency story." Faster training, longer stays and more presence on the floor were the effects he named. That executive is George Johnson, Advantage's Chief Operating Officer of Workforce Operations and Demonstration Services.